Showing one customer another customer's messages is the mistake to avoid when a platform shares Enterprise Frontier Safeguards (EFS) review material. The name on the case is no assurance, because a case tied to one user profile may include messages that other customers generated. The platform takes each message ID, finds its customer in the message ID log that it keeps, and drops everything not sent with the recipient's user profile. Only then does it show the customer the Safety Case.